An engineer at an insurance broker maintains an agent tool that runs inside the Zoom client. He is now working on a progressive web app (PWA) flow, and his code learns who the user is by reading a request header. He wonders whether that is sound.

The security guidance in the partner-built Zoom plugin for Claude, held in Anthropic's knowledge-work-plugins repository, has two relevant rules. For Zoom Contact Center app scenarios, where the app is a webview embedded in the Zoom client, use explicit user/session identity refresh paths:

```
authorize
getAppContext
```

For PWA flows, do not depend on the `x-zoom-app-context` header.

The header his code reads is `x-zoom-app-context`, so the second rule applies, and he removes that dependency from the PWA flow. In the Contact Center app, he refreshes user and session identity explicitly through `authorize` and `getAppContext`.